Contracts at a construction firm often arrive as bundles too large for one request, so the developer of its bid-review tool trims appendices before sending them to Claude Opus 4.5. She wants more room without paying more per token.

Claude Opus 5.6, the current Opus model, is the recommended replacement for the deprecated Claude Opus 4.5, and it improves on all three numbers she cares about. The context window, meaning how many tokens a request can hold, grows from 200K to 1M. Maximum output on the synchronous Messages API doubles from 64K to 128K tokens. Base pricing per million tokens (MTok) drops from $5 input and $25 output to $4 input and $20 output. Anthropic publishes a migration guide covering what changes when moving from Opus 4.5 to Opus 5.6.